Owen, a technical writer, had a Claude Code helper named researcher collect details about an internal library, and now its work is finished. He wants it to stop cleanly. He is running an agent team, Claude Code's experimental setup (enabled with `CLAUDE_CODE_EXPERIMENTAL_AGENT_TEAMS=1`) where a lead session coordinates separate teammate sessions.

To end a teammate's session gracefully, he tells the lead and refers to the teammate by name:

```text
Ask the researcher teammate to shut down
```

The lead sends that teammate a shutdown request. The teammate can approve it and exit gracefully, or it can reject the request and explain why, so Owen shouldn't assume the session has ended just because he asked. Shutdown behavior is one of the areas where agent teams have known limitations.